Two conditions decide whether an organization can see spend per claude.ai project or per cost code through the API: it must be a Claude Enterprise organization, and it must have access to project tags, the labels placed on projects. Both conditions apply even to a report split by project alone. The features in question, both in beta, are the Usage and Cost Analytics API's grouping by project (`claude_project_id`) and grouping by project tag (for example, `tags.claude_project[cost_code]`).